A newsroom research assistant is sold to publishers, and reporters can ask Claude anything through it. Its developer is adding a new publisher and wonders whether to forward the publisher's details to Anthropic and wait for someone there to vet them.

With Enterprise Frontier Safeguards (EFS), the beta on select models that keeps safety data in a bucket held by the vendor or customer, the first check belongs to the vendor. Where customers must be eligible, the vendor checks each one on its own systems. It then marks that customer's user profile, the API record that separates one customer's requests from others, as eligible. Anthropic makes the final decision and approves or declines it, so a mark alone isn't approval. The customer eligibility rules cover special cases.

One exception exists. If Anthropic has told the vendor that its customers apply directly, the vendor neither checks nor marks them.